**When a Claude Code hook changes permissions, which file does that end up in? I'd like some changes not to be written anywhere.**

You control that with `destination`, a field you set on every permission update entry that your `PermissionRequest` hook returns in `updatedPermissions`. There are four values:

- `session` doesn't write to any settings file, which is the choice you're after.
- `localSettings` saves to `.claude/settings.local.json`.
- `projectSettings` saves to `.claude/settings.json`.
- `userSettings` saves to `~/.claude/settings.json`.

Since the field belongs to each entry, a single response can save one rule to `projectSettings` and leave another at `session`. One change is never saved as you might expect: a `setMode` entry can't persist `bypassPermissions` as `defaultMode` under any destination.